An OpenTelemetry propagator is the component that writes trace context into request headers, and the Anthropic SDK has no separate one: it uses whichever propagator your application registered to add headers such as `traceparent` to each Claude API request. Requests with no `traceparent` header need the W3C trace context propagator registered with OpenTelemetry. If your HTTP client instrumentation already writes these headers, the SDK's `propagation` option, available in every SDK except C#, stops the SDK from sending them while it keeps emitting spans. In Python:

```python
from anthropic import Anthropic

client = Anthropic(open_telemetry={"propagation": False})
```